Dana runs a florist shop and wants her reports to look like her website, but she doesn't want a new look applied without seeing it first. Anthropic's Small Business plugin handles this in its onboarding skill, `smb-onboard`. The plugin's shared style guide, `small-business/shared/artifact-style.md`, says that when `smb-onboard` reads the business's website, it should pull the dominant background and accent colors, along with any font-family the site declares.

Nothing is applied at that point. The skill first shows the owner what it found, in plain words. The guide's own example is: *"Your site uses a deep green and a slab serif — want your reports to match?"* The colors and font are applied only on a yes. If Dana doesn't agree, they aren't applied, and the house default covers any business whose brand isn't known.